The text of a memory at an earlier point in its history can be read from a memory version in a Claude Managed Agents memory store on Amazon Bedrock (beta), but it is not always present. A redacted version has no text, a version whose `operation` is `deleted` has none, and a response in `view=basic` omits it; each case yields `null`. Otherwise the UTF-8 text as of that version is in the `content` field.